The marketing lead at a small software company is planning a product announcement for next month. His customers follow the company on LinkedIn and X, his developers watch YouTube, and a few community members prefer Twitch. He asks whether one tool inside Claude can reach all four.

According to its listing in the Claude marketplace, the Restream plugin can. The listing says users can schedule, broadcast and manage live streams "across 30+ platforms like YouTube, X, LinkedIn, and Twitch — directly from Claude." All four of his platforms are named there as examples of the more than thirty.

Those three verbs match his stages: scheduling the announcement ahead of time, broadcasting it on the day, and managing it along the way. He gets the plugin with the "Add to Claude" button on its marketplace page.